An engineer on a real-estate listing platform wants to predict the size at which Claude will view each property photo, so that boxes around windows and doors can be placed correctly. His helper function only caps the longest side, and its predictions are often wrong.

Claude applies two limits together. It picks the largest size that keeps the aspect ratio and satisfies both an edge limit and a visual token limit. The edge limit caps each side in pixels. The token limit caps the cost `⌈width / 28⌉ × ⌈height / 28⌉`.

| Resolution tier | Maximum edge | Visual token budget |
|---|---|---|
| Standard | 1,568 px | 1,568 |
| High-resolution | 2,576 px | 4,784 |

He first checks which tier his Claude model belongs to, then updates the helper to test both numbers for that tier. A candidate size counts as fitting only when it passes both checks.